Gate controls in a campground chain's staff assistant are scattered under names like `open_barrier`, `newCode` and `entry_hist`. When a ranger asks about gate access, a single lookup in the tool catalog turns up only part of the set.

The assistant relies on the tool search tool, the Claude Platform feature through which Claude searches tool names, descriptions, argument names and argument descriptions, then loads what matches. Consistent namespacing makes those searches more effective. Prefixing every name by its service or resource, in the style of `github_` or `slack_`, lets one search match the whole group.

The developer renames the tools `gate_open`, `gate_create_code` and `gate_list_entries`, and applies `reservation_` and `payment_` to the other two systems. The part after the prefix matters as well, because tool names should be clear and descriptive. `gate_list_entries` states what the tool does, while `entry_hist` leaves it to guesswork.